An open-source subtitle-cleanup tool calls Claude and advertises support for Python 3.9, with a 3.9 job in its continuous-integration (CI) matrix. A contributor's upgrade branch mixes renamed imports with a quiet removal of that job, and the maintainers hesitate to merge.

The `anthropic` Python SDK 1.x requires Python 3.10 or later, so a project that adopts it has to raise its own minimum to match and adjust the versions its CI tests. That step differs in kind from the rest of the upgrade. Almost every code edit for 1.x is mechanical, and a type checker such as `pyright` or `mypy` flags nearly all of them. The Python floor is a project-level decision that belongs to the maintainers. It is best proposed as a separate change, so they can accept it apart from the call-site fixes.